A dog groomer rarely reads her monthly insurance bill, and she worries that the price could climb without her noticing. The ap-processor skill in Anthropic's small-business plugin has a check for this. Its coding rules tell Claude to flag a recurring bill whose amount moved more than 10% from the prior period. The reason given is that the change is often the only visible sign of a rate increase the owner never agreed to. If her premium went from USD 200 to USD 230, a 15% move, the bill would be flagged. A move to USD 210, which is 5%, would stay under the line. Either way, a recurring bill does not approve itself for payment.